"Will $20 cover the whole month?" asks the founder of a recipe app, whose Claude agent tags newly submitted dishes every day. She wants a spending limit and assumes it works like a prepaid balance.

In Claude Managed Agents (beta), a scheduled deployment, which starts agent sessions on a cron schedule, accepts an optional `budget` object at creation or on update. Its shape matches a session budget, and the amount is in cents:

```json
{
  "budget": {
    "type": "limit",
    "max_list_cost": { "amount": "2000", "currency": "USD" }
  }
}
```

The cap is not a running total. The deployment copies it onto each session it starts, so every run is bounded separately and each one can spend up to about $20 USD. Thirty daily runs could therefore reach roughly $600. To plan monthly spend, the founder picks a per-run amount and multiplies it by the number of runs.